To cut screening work, a fintech startup's security engineer proposes a shortcut: skip the check for production database passwords whenever a request says it came from a coding tool inside an editor.

The request is an Inference hooks frame, which Anthropic sends to a Claude Enterprise organization's AI security server for an allow or deny verdict. The shortcut would key on `source.application` equal to `claude-code` and `source.client` equal to `"ide"`. Both fields can depend on what the app reports about itself, and Anthropic doesn't verify those reports. They are advisory routing metadata and not a trust boundary.

A security-critical decision therefore must not rest on them alone. The engineer keeps the password check running over `messages` for every request and uses the two `source` fields only to label log entries.